`spend` and `$/run` sit side by side in the `/claude-api hillclimb` status table for a Claude-powered app, but they measure different things. `spend` is accumulated spend, while `$/run` is the per-run cost of that round's variant. The example table makes the contrast visible over rounds 0 to 2: `spend` climbs 2.60, 9.70, 12.90, whereas `$/run` rises and then falls, going $2.60, $2.97, $1.40.